A technical writer is cataloguing the plugins that her team might add to Claude. For the crypto exchange entry she needs to record how many tools it exposes, how to recognize them by name and what ground they cover.

The entry is Gemini MCP, the plugin that brings the Gemini digital-asset exchange into Claude. Its listing in the Claude plugin marketplace on claude.com shows 19 tools, and every one begins with the prefix `gemini_`. They cover five areas. Authentication status has `gemini_auth_status`. Market data includes `gemini_get_order_book` and `gemini_list_prices`. Prediction markets include `gemini_list_prediction_events`. Networks and assets are represented by `gemini_get_network` and `gemini_get_assets_for_network`. Account data includes `gemini_list_balances` and `gemini_list_orders`. The writer can note the count of 19 and use the shared prefix to identify the plugin's tools in her catalogue. The listing describes the plugin as read-only.